**Reusing one request body for counting and for summarizing**

Code sometimes builds a single body, sends it off to measure its size, then sends it again to get a summary from Claude through on-demand compaction (beta header `compact-2026-09-04`, select models). The `compaction` parameter in that body is normally ignored during the measuring step. If the history holds a `tool_result` block with `status: "running"`, which async tools can produce, both steps fail with the same 400 error. That is the single exception to the parameter being ignored by the token counting endpoint.